Old chats pile up at the marketing agency where Ignacio is the Claude admin, and he sends a quarterly reminder asking everyone to tidy up. He would rather have idle conversations disappear by themselves, ideally after two weeks.

The custom data retention setting in Organization settings does this for Enterprise organizations. It governs conversations, projects, and artifacts. In the new unified Claude experience (Chat and Cowork unified), a conversation is kept until the member deletes it, or according to this setting if one has been set.

Two weeks is too short, since the minimum is 30 days. The clock also doesn't run from the day a chat began. It is measured from the most recent activity in the conversation or in any cloud session Claude started from it, meaning the sandbox work Claude does when a task needs code or files.